**Q: Can I talk to Claude from my Android home screen instead of typing? And does it need any setup?**

You can, using the microphone button on the Claude Android widget. Tap it and a new chat starts with voice dictation underway, so you speak your message rather than type it. As for setup, you may need to grant voice permissions if you haven't done so before. On first use you will also see a short explanation of how automatic recording works. The widget itself needs Android 8.0 Oreo or above, and dictated interactions started from it count toward your usage limit.